**Q: I paste everything I have into Claude: the full document, the whole message thread, any background I can find. More information means better answers, right?**

Not always. Giving an AI model more context can make its answers worse, a phenomenon called context degradation. It resembles cramming for an exam: there is a limit to how much can be held in mind at once, and the material in the middle tends to disappear first. Large language models show this pattern in long prompts. Pasting in a whole document, every message, or all the context you can gather feels thorough, but it does not reliably improve the result. When you prompt Claude, choose what goes in instead of including everything by default.